# Questions about what Anthropic runs and keeps in programmatic tool calling

**What does Anthropic operate?**
On the Claude API, programmatic tool calling lets Claude write code that calls your tools. Anthropic's version is sandboxed execution delivered as a managed service. Container management, running the code and secure tool call communication are handled for you, in an opinionated Python environment optimized for Claude along with its instructions. It is secure by default.

**What do I need to set up?**
A tool definition enables it, and no infrastructure is left for you to run. It requires the code execution tool at `code_execution_20260120` or later. It is the right choice when your platform and model are supported and you don't need your own execution environment. Claude Haiku 5.5 supports it, while Claude Haiku 4.5 accepts those tool versions but does not support programmatic tool calling.

**Does it use separate containers from code execution?**
No. The feature is built on the code execution infrastructure and runs in the same sandbox containers.

**How long is container data kept?**
Up to 30 days. That period covers container data, including execution artifacts and outputs. The feature is not eligible for zero data retention.

**How do I see what is happening when Anthropic runs the container?**
Log all tool calls and their results to follow the flow, and monitor container IDs to verify that containers are reused properly. Testing each tool independently before you turn on programmatic calling is also a recommended practice.